**Delete Plugin and `manual` marketplaces**

Delete Plugin (`DELETE /v1/organizations/plugins/{plugin_id}`) in the Claude API's Plugins API accepts only a Plugin that sits in a `manual` marketplace. A Plugin that is synchronized from a repository cannot be deleted this way, and the request returns HTTP 400. To get rid of a synchronized Plugin, remove it from the repository itself. Like the rest of the Plugins API, the endpoint is available to Claude Enterprise organizations only.